# Briefing: Growth Outlook and Financial Analysis in the initiating-coverage Report Template

**Subject.** The initiation report template in the initiating-coverage skill (equity-research plugin, Anthropic's anthropics/financial-services GitHub repository) places two analytical sections after its company description. Growth Outlook is labeled pages 20-22, and Financial Analysis & Performance is labeled pages 21-24.

**Growth drivers.** Growth Outlook starts by sorting drivers by horizon. Short-term drivers cover 1-2 years and medium-term drivers cover 3-5 years. Every major driver then gets its own analysis under four fixed headings:

- *Current State* gives baseline metrics and current performance.
- *Opportunity* gives market size, company positioning and growth potential.
- *Timeline & Milestones* gives expected near-term and medium-term progress.
- *Risks & Challenges* states what could prevent the opportunity from being realized.

**Projections.** Growth Outlook ends with Financial Projections, which has two elements. A revenue build-up visual shows how revenue grows from its current level to its projected level. A scenario analysis, presented as a table or chart, shows Bear, Base and Bull case projections.

**Density.** The layout principle for Financial Analysis & Performance is that it should be "VERY DENSE." It calls for 5-7 charts interspersed with financial tables, and each page should hold multiple elements, meaning a table plus 1-2 charts.

**Priority charts.** Two charts in that section are marked critical. Revenue by Product/Segment is a stacked area chart of revenue composition over time, and it shows mix shift and which products are driving growth. Revenue by Geography is a stacked bar chart that breaks revenue down by region over time.